"Privacy and legal" is a collection of 23 articles in the Claude Help Center at support.claude.com. Its articles cover Anthropic's privacy practices, the certifications Anthropic has obtained, Business Associate Agreements (BAA), and the Data Processing Addendum (DPA). The collection also holds updates to Anthropic's terms and policies, along with articles about reporting content from Claude or raising an intellectual property concern.